A researcher training models wants an interactive page for comparing results across runs. He writes analysis code daily but has never built a web front end, and nobody with that skill is free to help.

Data scientists at Anthropic were in this position, according to the July 24, 2025 article "How Anthropic teams use Claude Code". Despite not being fluent in TypeScript, they used Claude Code to build entire React applications for visualizing RL (reinforcement learning) model performance.

Their method was one-shot prompting, a single prompt describing the whole task, in a sandbox environment. The tool wrote entire TypeScript visualizations from scratch, without the data scientists understanding the code themselves. If the first prompt wasn't sufficient, they made slight tweaks and tried again. Anthropic tied that retry approach to a condition: it was used "given the simplicity of the task".